**`OTEL_LOG_TOOL_CONTENT` in the Claude Agent SDK**

`OTEL_LOG_TOOL_CONTENT=1` adds a `tool.output` span event to the `claude_code.tool` span, which wraps each tool invocation in Claude Agent SDK traces. The event can contain file contents, Bash output, and results from MCP tools, WebFetch, and WebSearch. Each attribute is truncated at 60 KB by default, and `CLAUDE_CODE_OTEL_CONTENT_MAX_LENGTH` changes that limit. Tracing, a beta feature, must be enabled. Tool content carried in span attributes has its own gates, separate from this variable. Leave it unset unless the observability pipeline is approved to store that data.